**Where to manage a connector after adding it**

Adjusting which tools need approval, signing Claude out of a service, and taking a service off your account are all done in one place. Suppose you connected an issue tracker to Claude and now want to do one of these things. Open the list at claude.ai/customize/connectors/yours and select the issue tracker's entry. What opens is the connector's own page, where **Tool permissions**, **Disconnect**, and **Remove** are found.